Metrics, strategy, risk and extreme concision suit a board; benefits, clear timelines and jargon-free language suit customers and other external readers. Shared goals and dependencies are the focus for cross-functional partners, and engineers need technical detail, implementation context, blockers and the decisions still needed. Leadership is served by something brief, high-level, strategic and focused on outcomes. This five-way matching of style to reader comes from the stakeholder-update skill in Anthropic's Product Management plugin, which has Claude ask who the update is for.